`base_url` and `http_client` are two constructor arguments of `Anthropic`, the synchronous client in the Anthropic Python SDK. The first sets a custom base URL for requests, and the `ANTHROPIC_BASE_URL` environment variable is an alternative to it. The second takes an HTTP client such as `DefaultHttpxClient`, whose `proxy` argument names a proxy.

```python
from anthropic import Anthropic, DefaultHttpxClient

client = Anthropic(
    # Or use the `ANTHROPIC_BASE_URL` env var
    base_url="http://my.test.server.example.com:8083",
    http_client=DefaultHttpxClient(
        proxy="http://my.test.proxy.example.com",
    ),
)
```